A research software engineer clones a collection of accelerated protein-modelling builds, sees a single permissive licence on the code, and cannot find any model weights. She wonders whether the download is incomplete and whether that licence covers everything.

The download is complete. In Anthropic's `uplifting-biomolecular-modeling` release, model weights are not included. They come from their providers under the providers' own terms, and each kit's `STOCK.md` names those terms.

The Apache-2.0 licence applies to the kit code. Each upstream tool keeps its own licence, which is in that kit's folder. The Binder Gauntlet guide in Anthropic's `anthropics/life-sciences` repository advises checking each upstream licence as she would for the tool itself, and recording the builds used in the run notes.